Judging whether a molecule looks like a drug depends on properties such as its polar surface area, its hydrogen bond donors and acceptors, its lipophilicity (ALogP), its Rule of Five violations, and its QED drug-likeness score. Claude can fetch these from the ChEMBL database, where they are calculated molecular properties. The ChEMBL connector exposes them through the tool named `get_admet`.